Missing scopes (the OAuth permissions an app has been granted) are the most common failure mode when working with Zoom GraphQL. The reason scopes matter is that GraphQL requests to Zoom still authenticate with OAuth. Both points are made in `graphql-queries.md`, the GraphQL example file in the `rest-api` skill of the Zoom plugin for Claude, which is found in the partner-built part of the anthropics/knowledge-work-plugins GitHub repository.